**My Claude Code background session has hung. Can I restart it from where I am?**

*One of my background sessions just sits there and does nothing, and Claude Code tells me it isn't responding. Is there a quick way to kick it?*

Yes, press Enter again. When a background session isn't responding, Claude Code shows one of these two messages:

```
Session isn't responding
Press enter again to restart this session — it isn't responding
```

The second message spells out the recovery: pressing Enter again restarts the session that has stopped responding. Both wordings are background session errors in Claude Code, and both report the same condition, which is a background session that is no longer answering.